**Q: Can Enrichr MCP Server check several libraries at once? Which kinds?**

It can. Multi-library enrichment analysis is the first feature on the Claude marketplace listing for Enrichr MCP Server, Tianqi Tang's Model Context Protocol (MCP) server for gene set enrichment analysis with the Enrichr API. The server queries multiple Enrichr libraries simultaneously. As for the kinds, the listing describes access to hundreds of gene set libraries, including GO (Gene Ontology), pathways, diseases, tissues and drugs. Those five are named as examples, since the listing also says the server supports all available gene set libraries from Enrichr.